**How to receive audio, transcription and recording events in the Zoom Video SDK for Windows**

These steps use the signatures listed in the Windows API reference of the partner-built Zoom plugin, found in Anthropic's knowledge-work-plugins repository.

1. Derive a class from `IZoomVideoSDKDelegate`, the SDK's C++ event interface. Since all of its methods are pure virtual, the class needs a body for each one before it can be instantiated.

2. Choose a raw audio callback. `onMixedAudioRawDataReceived` and `onSharedAudioRawDataReceived` supply only an `AudioRawData* data_`. `onOneWayAudioRawDataReceived` adds an `IZoomVideoSDKUser* pUser`, making it the only one of the three that names a user.

3. Implement the live transcription group. `onLiveTranscriptionStatus` reports status. `onOriginalLanguageMsgReceived` and `onLiveTranscriptionMsgInfoReceived` both take `ILiveTranscriptionMessageInfo* messageInfo`. `onLiveTranscriptionMsgError` takes two `ILiveTranscriptionLanguage*` arguments, `spokenLanguage` and `transcriptLanguage`.

4. Implement the recording group: `onCloudRecordingStatus(RecordingStatus status, IZoomVideoSDKRecordingConsentHandler* pHandler)`, `onUserRecordingConsent(IZoomVideoSDKUser* pUser)` and the argument-free `onHostAskUnmute()`.

5. Pass an instance to `addListener` on the `IZoomVideoSDK` object.

```cpp
class MyDelegate : public IZoomVideoSDKDelegate {
public:
    void onOneWayAudioRawDataReceived(AudioRawData* data_,
                                      IZoomVideoSDKUser* pUser) override {
        char* pcm = data_->GetBuffer();           // PCM 16-bit buffer
        unsigned int len = data_->GetBufferLen(); // length in bytes
    }
    void onMixedAudioRawDataReceived(AudioRawData* data_) override {}
    void onSharedAudioRawDataReceived(AudioRawData* data_) override {}
    void onHostAskUnmute() override {}
    // every other pure virtual method goes here as well
};

IZoomVideoSDK* sdk = CreateZoomVideoSDKObj();
sdk->addListener(new MyDelegate());
```